The hosting service for an MCP server should be one that handles HTTPS. It receives each request and passes it on to the MCP server's port. For a Streamable HTTP server written with the MCP Python SDK, that port is 8000 by default, and you need to set it in the hosting service's settings. The SDK's deployment guide covers the remaining settings.